In its first step, the break-trace skill of Anthropic's GL Reconciler plugin (`anthropics/financial-services`) tells Claude to pull the general ledger (GL) side of a reconciliation break. Claude is to use the internal-gl MCP, a Model Context Protocol connector, to fetch the journal entry or posting that produced the GL line in question. The fields to retrieve are the entry id, posting date, source system, batch id and preparer.